For a recorded talk on building production prompts and keeping them maintained through a migration of model or architecture, claude.com lists a session under the address "sf-the-prompting-playbook". That session, "How to build and maintain production prompts through model and architecture migration," was recorded at Code w/ Claude 2026 San Francisco. It is presented among that event's keynotes, demos and conversations with the teams behind Claude, all offered for replay.